**Structured outputs in place of a prefill**

Structured outputs is the Claude feature that makes a response follow a schema, and its request setting is `output_config.format`. In the Messages API it is the alternative to a prefill (an `assistant` message placed last for Claude to continue) when you need JSON that matches a schema. End `messages` with a `user` message when using it. An `enum` in the schema also limits a value to fixed options, apart from capitalization on Claude 5.5 and earlier models.